`user.message` and `user.define_outcome` are the only event types allowed in `initial_events`, the array that seeds a Claude Managed Agents session at creation, and the array holds 50 events at most. The tool-result kinds, namely `user.tool_confirmation`, `user.tool_result` and `user.custom_tool_result`, are rejected because no agent turn exists yet. `user.interrupt` is rejected as well, since there is no turn for it to stop.